A helper function in a pet-adoption matching app attaches a version string to each call to Claude, out of fear that requests would lack one. The developer maintaining it wonders whether it can be deleted.

It can. The Anthropic TypeScript SDK sends the `anthropic-version` header on its own, set to the API version for the SDK's major version, so `client.messages.create(params)` needs nothing extra.

An override is possible through the per-request `headers` option, which is what the helper was doing:

```typescript
const message = await client.messages.create(
  {
    max_tokens: 1024,
    messages: [{ role: "user", content: "Hello, Claude" }],
    model: "claude-opus-5-6"
  },
  { headers: { "anthropic-version": "My-Custom-Value" } }
);
```

Replacing the header this way carries a risk: it might result in incorrect types and other unexpected or undefined behavior in the SDK.